A product manager at a fintech company launched an AI assistant that answers questions about stock prices. Customers now ask about spinoffs and economic indicators too, but her engineers are booked for the quarter and cannot take on another release.

If the assistant gets its data through viaNexus vAST, a financial data server listed in the Claude marketplace, adding coverage does not need engineering work on the client. viaNexus calls the feature "Zero-Redeploy Dataset Upgrades". A client connects once via standard MCP (Model Context Protocol) protocols. After that, stock market, corporate event and macro data subscriptions can be expanded in the viaNexus console with no client code changes. The product manager would add corporate event and macro subscriptions in the console. Because vAST agents automatically discover the datasets that a subscription authorizes, the assistant's existing connection can then find the added data.